**I've worked with connectors before. I assume SuperBooks gives Claude a separate tool for every action, one for invoices, one for receipts, and so on?**

It doesn't work that way. The SuperBooks connector serves Claude just two tools, named `search_tools` and `execute_typescript`. Claude reaches the SuperBooks bookkeeping operations through that pair. Those operations include listing transactions, fixing a category or status, finding overdue invoices, drafting an invoice, matching a receipt to a transaction, tracking time and pulling reports such as profit & loss. The tool list on the SuperBooks page in the Claude marketplace shows the same two entries and no others.